To show that the On-Call Kit finds a team's own failure classes and does not simply assume CI's, Anthropic included a worked example from a different domain: payments and checkout. The scenario is invented. It follows an on-call channel named `#checkout-oncall` at a web shop that does not exist, through a full setup run from start to finish, and keeps the artifacts each phase produced. This example lives in the `examples/run1-webshop` directory of the `anthropics/oncall-kit` repository on GitHub.